**Q: I'm new to this, so maybe it's obvious, but once the Brand Voice plugin has our sales call transcripts, what is it actually reading them for?**

When the discover-brand skill searches transcripts in Gong, the tool that holds sales call transcripts, it looks for three things. One is company-specific value propositions. Another is phrases that recur across successful calls. The last is calls in which competitors are discussed, which the skill seeks out because those conversations reveal the company's positioning. The discover-brand skill belongs to Brand Voice, a Tribe AI plugin for Claude Cowork that turns scattered brand materials into brand guidelines.